Blank captions start appearing in a museum audio-guide generator. The Go program reports no error from `client.Messages.New`, yet there is no text to print. The call was copied from another file, and the line that limits the response length got lost.

The cause is an unset `MaxTokens`. The Anthropic Go SDK never verifies that required body or query fields have been filled in. Because `MaxTokens` is a required primitive, its zero value is not dropped; the request carries `0`. The Claude API can accept a `0` there and return no output, so the mistake may surface as an empty result instead of a failure. Setting the field restores the captions:

```go
message, err := client.Messages.New(context.TODO(), anthropic.MessageNewParams{
	Model:     anthropic.ModelClaudeOpus5_6,
	MaxTokens: 1024,
	Messages:  messages,
})
```